**`ANTHROPIC_BASE_URL` in the Agent SDK's `env` option**

`ANTHROPIC_BASE_URL`, when set through the Claude Agent SDK's `env` option, routes the session's API traffic through the gateway at that URL. The `env` option supplies environment variables to the Claude Code process running the session, so it does more than routing: the variables you pass can configure Claude Code itself, which includes tuning API timeouts and stall detection. In Python, the value below is merged over the inherited environment.

```python
from claude_agent_sdk import ClaudeAgentOptions

options = ClaudeAgentOptions(
    env={"ANTHROPIC_BASE_URL": "https://gateway.example.com"},
)
```